Staging and production can be kept apart on Claude Platform without giving up central billing and administration. The staging side can have its own members, service accounts, Developer API keys and resource limits, and the production side can have a different set. The feature that makes this division is the workspace: create one per environment within the same organization. The same approach separates teams or projects.